Restricting the tools of a Claude Code plugin agent is optional and is done with an array in the agent file's frontmatter, for instance `tools: ["Read", "Write", "Grep"]`. The same frontmatter gives the agent one of six colors (blue, cyan, green, yellow, magenta or red) through `color`, and sets `model: inherit`. These settings come from Step 4, "Convert to Agent File", of the AI-Assisted Agent Generation Template in the plugin-dev plugin.